Crunched, an AI Excel analyst for Excel power users, counts investment banking among the fields it serves. Anthropic's case study on the company said that, with Crunched running on Claude Opus 4.5, investment bankers ran additional scenarios that strengthened their client recommendations. It listed this among the economically useful work that had previously been cost-prohibitive.